**Q: I ran the release workflow for the Claude Agent SDK for Python, but main still shows the old version number. Did something break?**

Probably not, because main changes only after you merge the release pull request. The workflow in `.github/workflows/publish.yml` creates a release branch with the version updates and opens a PR to main containing:

- the updated version in `pyproject.toml`
- an updated `src/claude_agent_sdk/_version.py`
- an updated `src/claude_agent_sdk/_cli_version.py`, which records the bundled Claude Code CLI version
- an auto-generated `CHANGELOG.md` entry

Find that PR, review it and merge it. Main then reflects the new version information.